No rigid animation templates, no pre-made functions, no bundled graphics library and no emoji font rendering come with Anthropic's toolkit for Slack GIFs; emoji fonts are excluded because they are unreliable across platforms. Animation logic is instead written with PIL primitives such as ellipses, polygons and lines, supported by GIFBuilder, validators, easing functions, and knowledge of Slack's requirements and animation concepts. That division is the stated philosophy of the slack-gif-creator skill.